**Won't the Claude Agent SDK create the working folder for me?**

I pointed my TypeScript agent at a folder named `agent` that I hadn't made yet, figuring the SDK would create it. Now I get ENOENT errors on spawn. What's wrong?

**Answer:** The folder has to be there beforehand. In the Claude Agent SDK's `query()` options, `cwd` names the working directory where the agent runs, and that directory must already exist. For "ENOENT" errors on spawn, confirm that the `cwd` path is present, and create it if it is missing:

```bash
mkdir -p agent
```

If the message instead reads "Failed to spawn Claude Code process: spawn node ENOENT", the remedy is a different one: set the `executable` option to `"node"`.